A student teacher types only "Can you make my lesson work for different levels?" and attaches nothing. What comes next depends on where the lesson is.

The social studies reference of Anthropic's `k12-lesson-differentiation` skill sorts requests into four scenarios. In Scenario A, a lesson was produced or discussed earlier in the conversation, and Claude is told to use it directly without asking for it again. Scenario B covers an uploaded lesson, and B2 a lesson linked by URL. The student teacher's request is Scenario C, with no lesson present, so Claude is told to ask before proceeding, and to include the state if that is also unknown:

> "Happy to differentiate. Do you have a specific lesson in mind? You can paste it, share a file, or tell me the grade + topic + standard and I'll work from that."